To send a Claude request that includes `fallbacks` without triggering an error, route it through an SDK client that has no middleware attached. The error comes from pairing that parameter with a client configured to retry refusals by itself. That configuration is client-side fallback, a beta feature for the Messages API, added in the Python SDK as `BetaRefusalFallbackMiddleware`. Because the middleware is set once on the client, it covers every request sent through that client.